An internal admin page at a logistics firm crashes whenever it renders a new agent, because Tomás wrote it assuming every text and date field has a value. The agent object that the Claude API's Managed Agents returns from `POST /v1/agents` (in beta, with `managed-agents-2026-04-01` in the `anthropic-beta` header) has several nullable fields.

`created_at` is a timestamp in RFC 3339 format. `archived_at` is the date-time when the agent was archived, and it is null for an agent that is not archived. Both `description` and `system` are either a string or null. The `metadata` field is a map whose values are strings. With the response parsed into a Python dictionary named `agent`, the page can guard those cases:

```python
status = "archived" if agent["archived_at"] else "not archived"
description = agent["description"] or ""
system = agent["system"] or ""
```